# Briefing: the Wonder plugin for Claude

**What it is.** Wonder appears in the Claude marketplace as a design plugin. Its tagline reads: "Create and edit designs with Claude on a canvas where every design is real code." Claude is able to read from that canvas and write to it.

**What the listing promises.** Three outcomes are named. Users can generate UI from their code, sync designs and components, and ship faster. These are statements from Wonder's own listing.

**The workflow it describes.** The listing lays out a path from product to design and back. A user brings product context onto the canvas, then explores and refines UI there, and finally moves approved designs back into production without rebuilding them. Code and product context therefore sit at the start of the path, and production sits at the end.

**Tools for context and information.** Six of the plugin's tools carry names that concern context, guidance or general information:

- `get_basic_info` and `get_wonder_info` end in `_info`.
- `get_design_context` and `get_additional_context` end in `_context`.
- `get_design_guidelines` and `get_skills` complete the group.

All six start with `get_`. Two of them, `get_design_context` and `get_design_guidelines`, share the longer prefix `get_design_`. The marketplace page presents these tools as names in a list and adds the plugin through a link labeled "Add to Claude".